Priya runs backend work for an online tutoring startup. Users trying to connect their Zoom accounts hit an error on the way back from signing in. She has verified her redirect address and her state setting, and she wonders whether the way her app receives traffic could be at fault.

It could. Her app uses Zoom Rivet, and the "Rivet Common Issues" guide in the partner-built Zoom plugin of Anthropic's knowledge-work-plugins repository covers failed install page redirects and callback errors under "OAuth install/callback fails". After checking that `installerOptions.redirectUri` exactly matches the Marketplace OAuth redirect and that `stateStore` is configured and stable, the guide says to verify that the receiver mode supports User OAuth. It marks one receiver for caution: "Lambda receiver caveat". If Priya's app runs with the Lambda receiver, she should confirm its User OAuth support before looking further.